Apps that launch their own Claude Code at a version below 2.1.326 and pass it stdio, HTTP or SSE MCP servers had a breaking change to handle in release 0.3.333 of the Claude Agent SDK for TypeScript. From that release, the `mcpServers` configuration went in the initialize request by default and no longer on the command line. Such an app has two fixes: update Claude Code, or set the option whose default changed, `mcpServersDelivery`, to `'argv'`. The new default value is this one:

```ts
mcpServersDelivery: 'initialize'
```